# Duplicate detection compared: QuickBooks and Xero

The month-end-prep skill in Anthropic's small-business plugin adapts its duplicate checks to the ledger in use. Its gotchas reference describes these differences between QuickBooks and Xero.

| Question | QuickBooks | Xero |
|---|---|---|
| How does a purchase split across categories look? | It shows as several export rows sharing one `TxnID`, the transaction id. | It is one document whose `line_item_cardinality` is above 1. |
| What does Claude compare? | It groups rows by `TxnID` first and compares only transactions with distinct IDs. | It compares documents, never lines. |

In the QuickBooks case the danger is a false alarm. Unless rows are grouped by transaction id before anything is flagged, the parts of one purchase are reported as duplicates of each other.

Xero adds the opposite danger, a duplicate that is missed. When a bill is entered twice, both copies sit as unpaid documents, and no bank line appears until one is paid. A scan of bank lines finds nothing and reports the ledger clean, while the duplicate remains in the bills list waiting to be paid twice.

For that reason the skill directs Claude to search a Xero ledger's bills and invoices rather than its bank lines. The test looks for the same contact and the same total within 5 days, with both documents unpaid or one already paid inside the window. Of those situations, the skill calls the paid-once-about-to-be-paid-twice case the costly one.